Which license covers a copy of Anthropic's Ruby library for the Claude API depends on when the code dates from. A version released before the project moved away from the MIT License stays MIT-licensed, and so does any third-party contribution merged before that move. Apart from those exceptions, the Apache License, Version 2.0 applies to the Anthropic SDK for Ruby.